**We offboarded a customer and I want to delete their Claude user profile, but it's attached to a workspace. What's the order of operations?**

Archive the workspace first, then delete the user profile. On Claude Platform, a user profile (the `uprof_` record for one end customer) becomes attached to a workspace when someone sets `user_profile_id` in Create Workspace or Update Workspace. Deleting a profile attached in this way requires that the workspace be archived beforehand.

Archiving a workspace can't be undone. Before you take that step, confirm that you're finished with the workspace itself and not only with the customer's profile, because you can't restore the workspace after the profile is gone.